The Messages API list for Claude Platform on AWS differs from that of Amazon Bedrock (bedrock-runtime) only in the Mythos family, as far as classifier refusals go. A classifier refusal ends a response because a safety check declined the request. Claude Mythos 5.2 and Claude Mythos 5.1 are on the bedrock-runtime list and absent from the other. What Claude Platform on AWS does list is Claude Fable 5.2, 5.1 and 5, Claude Opus 5.6, 5.5 and 5, Claude Sonnet 5.6 and 5.5, and Claude Haiku 5.5.